**Worked Example: A "UI Change" That Calls a Vendor's API**

Suppose a team describes its launch as a UI change: a new panel on a customer dashboard, filled by a new API call to an outside vendor the company has not used before. Three categories of the Eight-Category Launch Review Framework, from the launch-review skill in Anthropic's Product Counsel plugin (product-legal), apply as follows.

*Security.* The category is skipped only for a UI-only change with no backend, and the framework warns that a "UI change" adding a new API call does not qualify. The reviewer therefore asks about new attack surface: endpoints, data at rest, access paths and auth requirements. Because security is not legal's call alone, the security team is brought in, and legal confirms that the review took place and its findings were addressed.

*Third-party interactions.* Skipping requires no new external parties, and this launch has one. The checks are whether a contract exists, whether there is a data processing agreement (DPA) if data flows, and whether the vendor's uptime or security failure becomes the company's problem. The reviewer compares the arrangement with the common findings: a new vendor without a DPA, an integration partner with different data practices, and an API dependency without a service level agreement (SLA).

*Contractual commitments.* Customers will see the panel, so the exemption for changes that are not customer-facing (internal tools, infra, changes invisible to users) is unavailable. The reviewer tests the launch against customer-facing promises in the Terms of Service, SLA commitments, marketing materials, published documentation and customer contracts, especially enterprise master services agreements with custom terms.